A backend developer named Tomás calls `GET /v1/organizations/webhooks` on the Claude API and receives a `404`. He checks the path three times for typos and starts to suspect that the route was never released. His request carries an API key and nothing else.

The missing piece is the beta header. List Organization Webhook Endpoints is in beta, and each request has to send `anthropic-beta: webhooks-2026-10-07`. Without that header the response is `404`, identical to the response for an API that does not exist, so nothing in the status code points to the header.

```bash
curl https://api.anthropic.com/v1/organizations/webhooks \
    -H 'anthropic-version: 2026-10-21' \
    -H 'anthropic-beta: webhooks-2026-10-07' \
    -H "Authorization: Bearer $ANTHROPIC_API_KEY"
```

A `404` that persists with the header in place can mean that Anthropic has not yet turned the feature on for his organization.